Two dispatchers at a bike-share operator send Claude the same question about a broken docking station, and the company's screening service drops the second as a repeat. Its author had been hashing the message text to catch duplicate deliveries.

Inference hooks, available only to Claude Enterprise organizations, already provide the right identifier. Anthropic sends each governed request to your AI security server, the HTTPS service that returns allow or deny verdicts, with a `webhook-id` header. The value is unique for each delivery and equals the body's `request_id`. Anthropic retries exactly once, after 100ms, and only when the connection attempt fails. That retry reuses the same `webhook-id`, so the header works as an idempotency key.

In a Python `BaseHTTPRequestHandler`, read it like this:

```python
delivery_id = self.headers.get("webhook-id")
```

Deduplicate on `delivery_id` and remove the text hash. Identical questions sent separately then count as separate deliveries.